**CLAUDE.md imports in Claude Code**

CLAUDE.md files gained the ability to import other files in Claude Code 0.2.107, released on May 9, 2025. Adding a line like the following to `./CLAUDE.md` loaded the additional file on launch:

```markdown
@path/to/file.md
```

An earlier release, version 0.2.54 from April 2, 2025, had given users a quick way to add to Memory by starting a message with `#`.